# Runbook: revoking and replacing a Claude app integration

Use this procedure when an app is compromised or retired and authenticates to Claude with App Attest through Claude for Foundation Models, the beta Swift package for Apple's Foundation Models framework (OS 27 betas). An app integration is the app's registration in the Claude Console.

## Assess

Devices hold workspace-scoped access tokens that expire after 1 hour and are good only for sending messages and counting tokens. A token identifies the app and holds no end-user identity, so per-user handling lives in the app. Revocation affects every bundle ID in the integration and is permanent.

## Revoke

1. Open `platform.claude.com/keys/app-integrations` in the Claude Console.
2. Locate the integration. The list spans all workspaces in the organization, and the **Workspace** filter narrows it to one.
3. At the end of the row, open **More actions** (three dots), select **Revoke**, and confirm.

Outstanding tokens are revoked, and devices can't obtain new ones.

## Restore

Access returns only through a new integration. Setup requires the admin role in the Claude Console organization and your Apple Developer Team ID.

1. Confirm in Xcode that the app target has the **App Attest** capability under **Signing & Capabilities**.
2. On the same Console page, click **Create app integration**.
3. Supply a name, the workspace to bill, the Team ID, and the bundle IDs (32 at most).
4. Take the new client ID from the **Overview** tab.
5. Update the app to use it:

```swift
ClaudeLanguageModel(
  name: .sonnet5,
  auth: .appAttest(clientID: "clid_...")
)
```